A contractor copies the Claude Cookbook zoom tool, which crops and magnifies image regions on Claude's request, into a client's Python project. The client runs a standard-resolution-tier model, and she wonders what to change.

Two constants describe the model's image limits: the longest permitted side in pixels, and the most visual tokens (28×28-pixel patches) an image may cost. The tool ships with values for high-resolution-tier models such as claude-fable-5 and claude-sonnet-5:

```python
MAX_EDGE = 2576
MAX_TOKENS = 4784
```

For standard-tier models, both should be 1568:

```python
MAX_EDGE = 1568
MAX_TOKENS = 1568
```

The tool uses these numbers to size the image before uploading and to size each magnified crop. With the high-resolution values left in place, an uploaded image could exceed standard-tier limits and be scaled down automatically, and Claude's pixel coordinates would then refer to that smaller copy.